A car-wash subscription company wants one data analyst capped at $5,000 of Claude spend a month. The developer's form collects whole dollars, and he needs to know how to name the person and what number to send.

The Spend Limits API sets a cap for a single Claude Enterprise member (it is not available to Claude Console organizations). In the Python SDK the call sits in the beta namespace and needs an Enterprise Admin API key with `write:spend_limits`:

```python
client = anthropic.Anthropic()

spend_limit = client.beta.organization.spend_limits.set(
    scope={"type": "user", "user_id": "user_01AbCdEfGh"},
    amount="500000",
    period="monthly",
)

print(f"id: {spend_limit.id}")
print(f"amount: {spend_limit.amount}")
```

`scope` says whom the limit covers: type `"user"` plus the member's `user_id`. `amount` is a string in minor units, so in cents `"500000"` is $5,000, while sending the form's `"5000"` unchanged would mean $50. The response exposes the spend limit's `id` and `amount`, which the form can display as confirmation.